A property management firm's tenant-message assistant has run for months in one Azure subscription, where Anthropic enabled legacy zero data retention (Legacy ZDR) for calls to Claude through Microsoft Foundry. During a reorganization, a platform engineer creates a fresh subscription, rebuilds the Foundry resource there, and assumes the approval followed the company.

It did not follow. On Microsoft Foundry, Legacy ZDR is off unless Anthropic has enabled it for that specific Azure subscription. ZDR on another Azure subscription doesn't carry over, and neither does ZDR on a Claude Console organization that the firm might also have.

For the new subscription, the engineer has to request Legacy ZDR again through the Anthropic account team or the Microsoft seller. The request is open to eligible customers and is subject to Anthropic's approval, so Legacy ZDR stays off there until Anthropic enables it.